**A throw at the end of a streamed TypeScript session**

When the last response of a conversation closes with an error result, for instance `error_max_turns` after the turn limit is reached, the `for await` loop reading a TypeScript Claude Agent SDK session throws. This applies to sessions started with streaming input, where `prompt` is an async generator of `SDKUserMessage` objects. To run code afterward, enclose the iteration in try and catch.

```typescript
import { query, type SDKUserMessage } from "@anthropic-ai/claude-agent-sdk";

async function run(prompts: AsyncGenerator<SDKUserMessage, void>) {
  const session = query({ prompt: prompts, options: { maxTurns: 8 } });
  try {
    for await (const message of session) {
      console.log(message.type);
    }
  } catch (error) {
    console.error(error);
  }
}
```